Every service at a small insurance-quoting startup is written in C#. The founders want to try an agent for researching competitors' published rates, using what Claude Platform offers for agents. Their engineer assumes this means adding a side service in a second programming language, with its own build and deployment.

A second language is unnecessary. The official Anthropic SDK for C# supports Managed Agents, so the experiment can be written in C# next to the rest of the company's code. One condition belongs in the engineer's plan: Managed Agents support in the C# SDK is in beta. The SDK they would use is the same one that handles tool use through the Messages API, provides the beta `BetaToolRunner` for automatic tool execution loops, and integrates with the Microsoft.Extensions.AI `IChatClient` interface.